Maintaining exponential productivity gains, rather than scaling linearly with headcount, is how one software development company intends to grow. It plans to do so by using tools like Claude, and it calls the aim staying "AI-native." The company is Headstart, and the goal is stated in Anthropic's Claude Platform customer case study about it.